**`enabledPlugins` as a policy key**

`enabledPlugins` can be set in any Claude Code settings scope, and managed settings lock it. Used as policy, `true` force-enables a plugin, while `false` blocks the plugin at every scope and hides it.

```json
{ "enabledPlugins": { "code-formatter@your-marketplace": true } }
```

The key doesn't install a plugin when its marketplace, the catalog it comes from, isn't registered or isn't allowed.